Setup of Enterprise Frontier Safeguards (EFS) for Claude Platform takes place in the Claude Console and has five parts:

1. Get access.
2. Add cloud resources, meaning storage buckets and encryption keys.
3. Turn on EFS for a workspace.
4. Optionally, set a policy for new workspaces.
5. Check the setup.

EFS is in beta. A customer uses it under its agreement with Anthropic, such as the Internal use only terms, the Commercial Terms of Service, and the Service Specific Terms.